`inferenceBedrockRegion` is the Claude Desktop on 3P (third-party) key that the app names "AWS region", and it is one of several Bedrock connection keys. Others are `inferenceBedrockBaseUrl` (Bedrock base URL), `inferenceBedrockServiceTier` (Bedrock service tier), `inferenceBedrockBearerToken` (AWS bearer token), `inferenceBedrockProfile` (AWS profile name), `inferenceBedrockAwsDir` (AWS config directory) and `inferenceBedrockAwsCliPath` (AWS CLI path). Six of these seven also work with the Admin Console, and `inferenceBedrockBearerToken` carries no such badge.